Once a learner has passed through Next Token Prediction, Knowledge, Working Memory and Steerability in the Claude Academy course "AI Capabilities and Limitations", two lessons remain. One is "When Properties Collide" and the other is "Next Steps". Both belong to the course's closing section, which is titled "Putting it all together and next steps".